**Q: I changed how `create` behaves on the stable side of the Anthropic TypeScript SDK. My guess is that I also need to look at the beta code and the other ways of sending a message. Is that so?**

Your guess is right on both counts. Among the rules the Claude SDKs share, the CLAUDE.md of `anthropic-sdk-typescript` describes stable and beta as parallel copies, covering both the generated types and the hand-written helpers over them. When you change one, check whether its stable or beta twin needs the same change.

The ways to create a message are copies too. Behavior added to `create` usually belongs on the streaming, parsing, and tool-runner entry points, so review each of those before treating the change as finished.